NVIDIA's 2026 survey, as cited in Anthropic's guide "Claude for the financial industry," found that 42% of financial services firms were using or assessing agentic AI, which the guide describes as systems that act on the work instead of only answering questions about it. More than half of those firms (56%) cited knowledge management and retrieval as their top overall use cases for AI agents.